**Every Monday morning I want an agent to summarize last week's support tickets with nobody pressing a button. A tutorial mentioned scheduled deployments, but my agent lives on Amazon Bedrock. Same approach?**

No. Scheduled deployments are not available in Claude Managed Agents on Amazon Bedrock, which is in beta. Use Amazon EventBridge Scheduler, the AWS service that can start sessions on a schedule, and have it start your weekly session.

For a run like this, check permissions first. With no policy set, the built-in tools default to `auto` (or `always_ask` where `auto` isn't available), so a tool call can wait for approval. The session then waits with no time limit until a client responds or interrupts it.